Marisol runs a two-truck landscaping business and wants help getting through tax season, but she worries that an AI tool will make quiet mistakes that her accountant has to untangle later. She asks what guards against that.

The tax-season-organizer skill belongs to Anthropic's small-business plugin, kept in the GitHub repository anthropics/knowledge-work-plugins. It includes a reference file, gotchas.md, titled "Good / Bad Patterns", which sets common failure modes in tax estimates and 1099 preparation beside the better approach. Its topics include calculations, assumptions, payee deduplication and S-corp owners.

The plugin's README also sets a limit that applies to Marisol. The plugin assists with small business workflows but does not provide financial, tax, legal or HR advice. All outputs should be reviewed by the owner and, where appropriate, by a qualified professional before use.